The Claude for Financial Advisors plugin includes eleven partner connectors, and Anthropic's changelog describes what they cover by area. It names five areas: research, fund data, alternatives, planning, and meeting context. The changelog introduces these with the words "areas such as," which presents the five as examples of the connectors' coverage rather than as a complete list.